"AI vendoring" is a practice in Anthropic's "Zero Trust for AI Agents" guide in which a frontier model reimplements the subset of a dependency's functionality that a team actually uses. It applies to small dependencies that are not actively maintained and that score poorly on OpenSSF Scorecard, a tool that automatically scores dependency health. Anthropic says this is often safer than continuing to depend on them, and that it should be treated as a standard response to an unhealthy dependency, not an exotic workaround.